**Can I list a tool in the request yet keep it out of Claude's context for now?**

Yes, using mid-conversation tool changes (beta) on the Claude API. Set `"defer_loading": True` on the tool, at the same level as `name`, `description` and `input_schema`. In this Python list the second tool is deferred:

```python
tools = [
    {"name": "search_database", "description": "Search customer records",
     "input_schema": {"type": "object", "properties": {"query": {"type": "string"}}}},
    {"name": "send_email", "description": "Send an email",
     "input_schema": {"type": "object", "properties": {"to": {"type": "string"}}},
     "defer_loading": True},
]
```

The request knows about `send_email`, but it isn't loaded into the model's context until a `tool_addition` block, on a system-role message appended to `messages[]`, surfaces it. The feature requires beta header `inline-tools-2026-09-15` or `mid-conversation-tool-changes-2026-07-01` (the only one on Bedrock Mantle and Vertex) and a supported model such as Claude Opus 5.5; Claude Sonnet 5 is unsupported.